**What kinds of sessions fill the rows with no project?**

Not every unit of usage has a project when it happens, so a usage or cost report grouped by `claude_project_id` can contain rows with no project. Certain sessions can be the cause. Examples are a Cowork session that was started on claude.ai and a chat in the version of claude.ai chat that has Cowork's features, called Chat and Cowork unified. Only unassigned usage older than December 15, 2026 (UTC) can leave those rows. Reporting by project is a beta feature of Claude Platform's Usage and Cost Analytics API, with the header `analytics-usage-cost-2026-08-24`.